Imagine a script that uses the Claude Tag API (beta, available only to Claude Enterprise organizations) to send each Bundle the instructions it already has. The request would alter nothing, yet it fails for the Bundle that belongs to the on-call setup. That Bundle is changed in claude.ai. The script sees status `400`, the message `bundle_id: the on-call bundle is edited in claude.ai`, and the error code `bundle_on_call`.